**Q: `ZOOM_ACCOUNT_ID`: when needed, where found?**

It is needed in Server-to-Server (S2S) OAuth mode. The Zoom plugin for Claude, in Anthropic's knowledge-work-plugins GitHub repository, covers this in the environment variables reference of its rest-api skill. That reference says the key is used for the account token grant, and its notes advise using `ZOOM_ACCOUNT_ID` for server-to-server service integrations. You find the value in Zoom Marketplace, in the Server-to-Server OAuth app credentials. It goes in `.env` next to the two keys that are always required:

```
ZOOM_CLIENT_ID=
ZOOM_CLIENT_SECRET=
ZOOM_ACCOUNT_ID=
```